**I'm new to file formats and never know what I'm giving up when I change one into another. Can the Convertfile plugin for Claude explain that to me, or does it only do the converting?**

It does both, through a component named `convertfile-conversions`. According to its description in the Claude marketplace, this part of the Convertfile plugin converts a picture, a sound or a text file with Convertfile. It also answers what a file format is and how a conversion goes.

Those answers cover three things about a conversion: what it keeps and loses, the settings, and whether it is free. Your question about what you give up matches the first of them. Before converting a sound file, for example, you could ask what the conversion would lose and whether it costs anything.